**I work at a government agency. Our vendor sent a link to apply to Anthropic, but we have no majority owner or revenue figure. Are we stuck?**

You aren't. Public bodies, such as government agencies, give different details when they apply for zero data retention or Enterprise Frontier Safeguards (in beta) from a vendor's link to Anthropic's Verification Portal. Collect a government web page that names your agency. You can then skip the finance figure, the majority owner, and the registration details.

One exception applies. A separate legal entity still provides its registration details, and so does a lab, enterprise, or fund that a government owns or controls.